A hospital operations manager keeps hearing colleagues talk about software that "does the work itself" and asks how that differs from the scheduling and billing tools she already uses. Anthropic's foreword to The 2026 State of AI Agents Report draws this distinction. Traditional software, it says, waits for human input. AI agents instead reason through problems, make decisions and take action autonomously. The range of work Anthropic gives runs from multi-step coding workflows to cross-functional business processes. The foreword also makes a claim about maturity: over the several months before it was written, agents had moved from experimental technology to infrastructure that enterprises use in production. The practical test she can take from this is whether a tool sits idle until someone acts or works through steps and decisions autonomously.